Product judgment, context engineering and knowing what to build were the hard part of three real builds, while the code itself was easy. That claim concerns a SaaS product made in 10 days, a multi-city community on MCP integrations and an enterprise advisory pipeline. It comes from the description of a session at Code with Claude London, titled "When code is a commodity, what actually matters in product development".